**Is self-hosted Claude Managed Agents GKE-only? Our clusters are on Amazon and Azure.**

It runs on other Kubernetes clusters too. In `cma-values.yaml`, the values file for the sandboxes chart, set `platform` to `eks` for Amazon EKS, `aks` for Azure Kubernetes Service, or `generic` for anything else:

```yaml
platform: eks
```

Each of the three requires the upstream Agent Sandbox controller with its extensions, plus a network plugin that enforces NetworkPolicy. Each also has its own node or runtime requirements.

For a starting point, the release archive ships a complete values file per kind of cluster in `kubernetes/chart/examples/`. Read the Amazon EKS one before copying it, since it deletes a session's files after 7 idle days.